**`skills` with a list of names**

Passing a list to the `skills` option of the Claude Agent SDK restricts Claude, in the main conversation, to the Agent Skills named in it. The following options allow exactly two skills, `pdf` and `docx`.

Python:

```python
options = ClaudeAgentOptions(skills=["pdf", "docx"])
```

TypeScript:

```typescript
const options = { skills: ["pdf", "docx"] };
```